**Q: We route Claude Desktop to Amazon Bedrock through a VPC endpoint and never set `toolSearchEnabled`. I assumed unset means tool search is off. Right?**

That assumption is out of date for your setup. Claude Desktop v19.56994.1 (2026-12-22) changed the managed setting `toolSearchEnabled` so that, when it is unset, tool search and Claude Code's other experimental betas are on where the base URL of Amazon Bedrock or Vertex AI is Amazon's or Google's own host. A VPC endpoint was the example given for such a host. Two conditions had to hold together: the setting is unset, and the base URL points at the cloud provider's own host. Note that the change reached beyond tool search and also turned on Claude Code's other experimental betas.